**Q: Lucky me, both my dad and my best friend gave me Claude gift subscriptions! I figured I'd enter them back to back and bank all the time at once. That works, right?**

No, that won't work. Recipients of Claude gift subscriptions cannot redeem multiple gifts at one time, and redemptions can't be stacked. You can't enter the two gifts together to combine them. As you decide which one to redeem, check when each was bought, because a previously purchased Claude gift expires 365 days after its purchase date. The gift bought earlier is the one that expires first.